# Worked Example: Reading Promptfoo Results for Claude Classification Prompts

Suppose you have the Claude Cookbook guide "Classification with Claude" (May 19, 2024) and want to interpret its results from Promptfoo, an LLM evaluation toolkit. Producing results starts with `cd ./evaluation` and the setup steps in `./evaluation/README.md`. For analysis, the Python notebook calls `pd.read_csv("./data/results.csv")`, counts "PASS" in every result column, and divides by the number of rows.

The checked-in file was recorded on the older `claude-haiku-4-5`, with 68 insurance support tickets. RAG means retrieved example tickets in the prompt, and CoT means chain-of-thought reasoning before the label.

| Temperature | Simple | RAG | RAG w/ CoT |
|---|---|---|---|
| 0.0 | 70.59% | 94.12% | 95.59% |
| 0.2 | 70.59% | 92.65% | 95.59% |
| 0.4 | 69.12% | 94.12% | 94.12% |
| 0.6 | 72.06% | 94.12% | 94.12% |
| 0.8 | 70.59% | 89.71% | 95.59% |

Read down each column. RAG w/ CoT barely moved, which suggests that on `claude-haiku-4-5` the reasoning step stabilized outputs against sampling randomness. RAG alone stayed between about 89% and 94% and was lowest at 0.8. Simple sat near 70% throughout, consistent with the model depending chiefly on the category definitions. Current Claude models do not accept `temperature`, so these rows describe only that recorded run.

Next convert percentages into tickets. A score of 95.59% is 65 of 68 and 94.12% is 64 of 68, so a single ticket separates them. For production, the guide calls for hundreds or thousands of test examples, along with A/B tests of prompt variants, model comparisons such as Haiku versus Sonnet, regression detection, and version control of prompt performance. Jupyter notebooks remain the place for rapid iteration.